A retired teacher was paying for Claude Pro when her son gave her a paid Claude plan as a present. Partway through the gift she thinks about cancelling, and assumes she can undo it later and simply return to her old Pro plan. Gifted plans work differently. If she cancels a gifted Claude plan, she keeps it until the gift's end date, and then her account moves to the Free plan. Resubscribing before that date doesn't change when the gift ends: it still finishes on the same day. The paid plan she had before the gift, her Claude Pro subscription, won't restart either. She should decide with that in mind before she cancels.